A GitHub Actions job that authenticates to Anthropic's Admin API through workload identity federation can't count on presenting the same JWT twice. Every new process and every access token refresh needs a newly written JWT in the file that `ANTHROPIC_IDENTITY_TOKEN_FILE` points to. The reason is the default single-use rule, which applies to any JWT carrying a `jti` claim, as the tokens from GitHub Actions do.